**Q: I've got a big pile of prompts to run through Claude and heard batching is the thing to use. Do I send them off and read the answers from that same response, like a normal call?**

Batch processing on the Claude API works in two steps. You first submit your requests to the batch API endpoints, using the batch request format. You then poll for results, which means checking back repeatedly until they are available.

Structure your code around that split: one part builds and submits the requests, and another part polls and collects the results. Code that expects the answers at submission time is missing the polling step.